**Q: Naming a specific tool in `tool_choice` got rejected on Claude Mythos 5.2. Would "any tool" be accepted instead?**

Both forms of forced tool use fail on that model. These two settings get the same response from the Claude API:

```json
{"tool_choice": {"type": "any"}}
```

```json
{"tool_choice": {"type": "tool", "name": "lookup_order"}}
```

The 400 reads `tool_choice: type "tool" and "any" are not supported for this model.` It comes from Claude Fable 5.2 and 5.1, Claude Mythos 5.2 and 5.1, Claude Opus 5.6 and 5.5, and Claude Sonnet 5.6 and 5.5. Switching endpoints doesn't help, since `count_tokens` and Batches return it as well. Send `{"type": "auto"}` with a prompt instruction, or use structured outputs.